A junior lawyer finds the wording of a statute through an online data service and is about to paste it into a court filing. Her supervisor asks which text counts if the service and the government's version differ. For Twinkle Hub, listed in the Claude marketplace, the answer is stated outright. Twinkle Hub is an independent service, not an official government one. Its listing says: "For anything with legal effect, the originating agency's published document governs." She can use Twinkle Hub to locate the provision, since legal and regulatory research is among its typical uses, and the listing says each response states its source. For the filing, which has legal effect, she should rely on the document that the originating agency published.